**Decision guide: errors and warnings in Step 4 of the clinical-trial-protocol skill**

Step 4 (Clinical Protocol Operations and Statistics) of the clinical-trial-protocol skill, found in Anthropic's anthropics/healthcare repository, defines three failure cases. Two produce errors, and one produces a warning with a fallback.

*Is Step 3 unfinished?* Claude is instructed to show an error that includes the current value of `step_3_status`. The remedy is to complete Step 3, which generates the intervention details. The message opens this way:

```
Error: Step 3 must be completed first.
Current status: step_3_status = [status]
```

*Are earlier protocol files absent?* Step 4 expects `waypoints/02_protocol_foundation.md` and `waypoints/03_protocol_intervention.md`. When they are missing, the error lists both and asks the user to finish Phases 2 and 3 of the skill first.

*Did the sample size calculation fail?* Protocol generation continues in this case. The skill has Claude display a warning and switch to a pattern-based approach, taking the enrollment target from the similar trials gathered in the skill's Phase 1 research:

```
Falling back to pattern-based approach using similar trials from Phase 1.
⚠️  IMPORTANT: Sample size requires biostatistician review and validation.
```

The quality checks that precede finalizing accept either outcome: a calculation that completed successfully, or a fallback that carries its disclaimer. Those checks also ask that the sample size section use the actual values from the calculation JSON file, that Section 10 include all operational subsections, and that Section 11 list 30-60 references organized by category.